# How to Create an Agent for a Claude Code Plugin

In a Claude Code plugin, an agent is an autonomous subprocess that handles a complex, multi-step task independently. It is written as a Markdown file with YAML frontmatter, followed by a system prompt that defines its behavior. The agent-development skill, part of the plugin-dev toolkit in the GitHub repository anthropics/claude-plugins-official, sets out nine steps for building one.

1. **Define the purpose.** Decide what the agent is for and under which conditions it should trigger.
2. **Choose a creation method.** The two options are AI-assisted generation and manual creation.
3. **Create the file.** It goes at `agents/agent-name.md` inside the plugin.
4. **Write the frontmatter.** Every required field must be present: `name`, `description`, `model` and `color`. The `tools` field is optional.
5. **Write the system prompt**, following the skill's best practices.
6. **Name and detail the triggers.** The description names 2-4 trigger scenarios in prose, and a section of the agent body headed "When to invoke" gives the detail for each.
7. **Validate** the agent with `scripts/validate-agent.sh`.
8. **Test triggering** with real scenarios.
9. **Document** the agent in the plugin's README.

Step six divides the trigger information between two places. The short prose summary sits in the `description` field, which is loaded into context whenever the agent is registered so that the harness can decide when to dispatch it. The worked scenarios sit in the body, and the description points to them.

Steps seven to nine begin once the file is written. In the skill's order, validation comes first, a triggering test against real scenarios comes second, and the README entry closes the workflow.